**Confirming that one history-edit fix worked**

After changing a Claude API harness to stop one edit that was invalidating `thinking` blocks on Claude Fable 5.1 or another preserved-thinking model, look for one result: the line describing that edit is gone. If the fix targeted `messages[2] (user) content[1] (text) removed`, that entry should no longer appear when the two requests at the conversation's first break are compared again. The entry is the fix's attribution line, and the comparison, run with `prefix_diff.py`, is called the pair diff.